**What is the Claap plugin I see in the Claude marketplace?**

Claap is a plugin listed in the Claude marketplace that brings a sales team's context into Claude. Once it is added, a user can ask Claude about any deal, call or objection. Claap's listing describes it as "Your sales context, inside Claude" and says the user gets a sourced answer in seconds. The speed and sourcing are Claap's own claims about its product. A typical question would concern what happened on a recent call or which objection came up on a particular deal.